**Worked example: two organizations, one AWS account**

A company runs two Anthropic organizations, one for its retail product and one for internal tools. Both use Claude Platform on AWS, and both have been confirmed eligible for Enterprise Frontier Safeguards (EFS), the beta Zero Data Retention offering that stores safety data in customer-owned buckets. Retail has two workspaces that need EFS, and internal tools has one. The infrastructure team wants everything in a single AWS account and manages it with Terraform.

The shared account is allowed, since multiple Anthropic organizations can use the same AWS account. A single shared bucket is ruled out. Each organization must have its own bucket and its own KMS key, and a bucket becomes tied to one organization once it is used. The minimum is therefore two buckets.

Retail prefers to separate its two workspaces. Claude Platform on AWS lets every workspace have its own bucket, chosen in the Claude Console, so the count rises to three. Google Cloud Storage would have called for a conversation with the Anthropic account team first, because of Anthropic's limit on buckets and workspaces, but these buckets are in Amazon S3.

Three buckets in one account need three Terraform folders, because each connected bucket requires its own. A team using CloudFormation would deploy three stacks.

Two platform details finish the plan. Customer-managed encryption keys on Claude Platform on AWS come through AWS KMS, so the team uses that service if it decides to attach keys. Access Transparency, which records access to data by Anthropic personnel, turns on for one workspace at a time there, so the team checks it for each of the three workspaces.